For a Claude user who wants PDFs checked or edited while the files stay on their own machine, the Claude marketplace has a plugin that claims exactly this: Omitly. The promise that a user's PDFs never leave their machine comes from Omitly's own listing, which also says the plugin runs on the user's computer and calls its PDF tools on-device.